**Q: For a yes/no outcome such as treatment success, the clinical-trial-protocol skill goes with chi-square or Fisher's exact, doesn't it?**

Yes. For a binary primary endpoint, such as the proportion of participants achieving treatment success at 6 months, the clinical-trial-protocol skill in Anthropic's anthropics/healthcare repository names the chi-square test or Fisher's exact test. The sample size text in Section 9.2 states the expected proportion in the control group (P1), the expected proportion in the treatment group (P2), and the absolute difference between them (P2 - P1), citing similar trials for both proportions. It typically assumes two-sided alpha of 0.05 and power of 0.80, with 1:1 allocation unless a different ratio is specified.